**Is there a Claude plugin that can build a budget or forecast for me, and keep it as something I can update later?**

Layerz: Financial Models, a plugin listed in the Claude marketplace at claude.com/marketplace/plugins/layerz, is meant for that job. With it, your agent builds budgets, forecasts, business plans and cash flow plans, and keeps them as live financial models. The listing describes those models as made of items, formulas, dependencies and scenarios, so a forecast is held as a structure of connected parts and not only as a set of final numbers. All four document types named in the listing, from a budget to a cash flow plan, are built and kept this way by the agent.